**Can the Claude API try another model for me when a request gets refused?**

*Right now I catch refusals in my own code and send a second request to a different model. Is there something built in?*

Yes. Claude Platform has server-side fallback, which retries a refused request on another model inside the same API call. Your app sends one request and receives one response, with the API handling the retry. The feature is in beta on the Claude API and on Claude Models on Google Cloud (Anthropic managed), and it needs the beta header `server-side-fallback-2026-07-01`. In the Python SDK, you pass `fallbacks="default"` and `betas=["server-side-fallback-2026-07-01"]` to `client.beta.messages.create`, using a supported model such as `claude-opus-5-6`. Keep some refusal handling, though: a response can still end with the stop reason `refusal`, which means that no model answered.